**Q: Our team uses Claude Desktop on 3P across a mix of machines, some Windows and some Linux. Will the egress allowlist stop Claude from running `curl` against arbitrary hosts in a Code session on all of them?**

Only on the machines where Claude Code's sandbox runs. In Code sessions of Claude Desktop on third-party (3P), a shell command inside that sandbox reaches just the hosts listed in `allowedEgressHosts`. While the list is empty, it reaches no host at all.

Windows is different, and so is Linux when Claude Code's sandbox dependencies are missing. On those devices shell commands run unsandboxed, so they can reach any host that your network allows, whatever the list holds. If that isn't acceptable, you can keep Code off such devices by disabling it there.